The database backup step in an upgrade of self-hosted Claude Managed Agents pipes `pg_dump` into the `age` encryption tool, and it counts only if it finishes without errors. Any error at all makes the resulting backup unusable, on Kubernetes and on Docker Compose alike. Find and fix the cause, then repeat the backup before moving on to the new release. As an optional further check, you can test the backup to confirm that it loads.